**Is encryption under the stack's KMS key enforced only for transcripts, or for the EFS review files too?**

It covers both. In a customer-held Amazon S3 bucket for Claude Platform's Enterprise Frontier Safeguards (EFS), every `s3:PutObject` grant on the transcripts role and the review role includes these two conditions:

```yaml
StringEquals:
  s3:x-amz-server-side-encryption: aws:kms
  s3:x-amz-server-side-encryption-aws-kms-key-id: {"Fn::GetAtt": [RetentionKey, Arn]}
```

`RetentionKey` is the KMS key that the CloudFormation stack creates for the bucket. A write has to ask for SSE-KMS (server-side encryption with KMS) and name that key by its full ARN. Five kinds of object end up encrypted under the key this way: transcripts, setup probes, review cases, review summaries and review notices.